How did Anthropic make its SDK usable from a browser? The change of August 22, 2024 was in the responses that the Claude API sent back. Developers enabled the feature on their side by setting `dangerouslyAllowBrowser: true` when they instantiated the SDK, and the API did its part by including a new set of headers in its responses: CORS headers.